The score for a museum's exhibit-guide assistant, which runs on Claude, fell from one test run to the next, and the developer cannot say why. The only thing saved from either run is a single average in a spreadsheet cell.

An aggregate score alone is not enough for hill-climbing, the `/claude-api hillclimb` loop of running an eval, reading failures, making a change and running again. Every eval run must capture four things for each case:

- the full transcript of the exchange
- the `model`
- the `usage`, meaning input, output and cache token counts
- the grade dict, which holds that case's grading results

With those saved, the developer can open the visitor questions that failed and read what the assistant actually said. The transcript and the score for a case must come from the same model call.